O(n²) complexity is an algorithmic bottleneck that can come from nested loops. Replacing an O(n²) algorithm with an O(n) implementation does not pay off equally everywhere, according to Anthropic's October 6, 2025 article "Optimize code performance quickly." With large datasets the replacement shows dramatic gains, and with small datasets the difference is minimal.